**Planning worksheet: sort your tools before the first Claude API request**

On Claude models with preserved thinking, such as Claude Sonnet 5.6 and Claude Fable 5.2, editing `tools` mid-conversation can invalidate thinking and fail the prefix check with a 400 error. Sorting tools in advance shows which beta headers an agent needs. The example is a research assistant.

| Situation | Example | Method | Beta header |
|---|---|---|---|
| Known at the start, offered later | A citation exporter | Declare it on the first request with `defer_loading: true`, then name it in a `tool_addition` block | `inline-tools-2026-09-15` or `mid-conversation-tool-changes-2026-07-01` |
| Known at the start, withdrawn later | A paid database search | Name it in a `tool_removal` block | Either of the two above |
| Schema changes mid-conversation | A search tool gains a date filter | Define the tool in a `tool_addition` block | `inline-tools-2026-09-15` |
| MCP server connected late through the MCP connector | A user's notes server | Define its `mcp_toolset` in a `tool_addition` block | `inline-tools-2026-09-15`, plus `mcp-client-2026-09-15` or `mcp-client-2026-11-21` |

When the full tool set is known up front, every tool goes into the first request, and at least one of them must not be deferred. The first two rows run on either header, while the last two depend on `inline-tools-2026-09-15`, so check which headers your platform takes.

The `tool_addition` and `tool_removal` blocks sit in the `content` of a `role: "system"` message added after the newest user message. Only some platforms and models accept such mid-conversation system messages. On a platform that does, every model with preserved thinking is covered. If the assistant can switch to a model that takes no system messages, any reminder it sends on that model has to be a text block in the user message.